Two contractors on the same mobile app project compared screens in late May 2025. Dev reached Claude Code through Bedrock, Priya used a Console account, and the two saw different Sonnet names. Dev suspected a broken install. He also wanted a way to turn off one of the thinking behaviors.

Both points trace back to Claude Code 1.0.1, released on May 22, 2025. That version changed model references to show provider-specific names: Sonnet 3.7 for Bedrock and Sonnet 4 for Console. In that release, Dev seeing Sonnet 3.7 while Priya saw Sonnet 4 was the intended display.

Version 1.0.1 also added `DISABLE_INTERLEAVED_THINKING`, which gave users the option to opt out of interleaved thinking. That was the switch Dev was looking for.